**Troubleshooting: moving a Claude Mythos agent with async tools to Claude Platform on AWS**

*Situation.* A team runs Claude Managed Agents on the Claude API with `claude-mythos-5-2`. Its sessions use async tools, the beta feature that lets the agent respond to messages while tool calls are still running. The team plans to run the same setup on Claude Platform on AWS and can't find its model among the supported ones.

*Cause.* Claude Mythos 5.2, Claude Mythos 5.1 and Claude Mythos 5 support async tools on the Claude API and on Claude Models on Google Cloud (Anthropic managed). None of the three is listed for async tools on Claude Platform on AWS, so stepping back to an earlier Mythos version does not help. The Mythos family is the only gap between the platforms' lists.

*Fix A: keep the model.* Stay on the Claude API, or use Claude Models on Google Cloud (Anthropic managed).

*Fix B: keep AWS.* Choose one of the 11 models listed there. They are three Fable versions (5.2, 5.1, 5), four Opus versions (5.6, 5.5, 5, 4.8), three Sonnet versions (5.6, 5.5, 5), and Claude Haiku 5.5.

*Related mix-ups.* A team on a Claude 4-generation model should know that Claude Opus 4.8 is the only one listed for async tools. Among Haiku models, only Claude Haiku 5.5 is listed. Each of those two works with the feature on all three platforms.

*Also confirm.* Requests must carry the beta header `managed-agents-2026-04-01`. It is the one beta header listed as required for async tools.